**Q: I keep getting vague, unhelpful replies from Claude. Is there some trick I'm missing, or is it just luck?**

Start by looking at the prompt itself. Claude works best when it receives clear and specific instructions, so a prompt that isn't producing a helpful answer can be improved by making those instructions clearer and more specific. Reread what you sent and check whether it says exactly what you want. "Help with my essay" leaves a great deal open. "Shorten the introduction of the essay below to one paragraph and keep my main argument" names the task, the part of the text, and the result you expect. Rewrite the loose parts of your prompt in that way and send it again.